A bedtime-story app lets a parent hand an ongoing tale from a pirate narrator to a sleepy-owl narrator, which means a different system prompt over the same story. The first attempt copied messages and settings by hand and missed some.

The app uses the SDK helper for message threads, a Claude API beta (header `message-threads-2026-08-12`) that keeps the conversation on the server. The helper packages its fields and the full conversation as params:

- Python, TypeScript, Ruby: `thread.params`
- C#, Go: `thread.Params`
- Java: `thread.params()`
- PHP: `$thread->params()`

Passing them, with `system` swapped for the owl's prompt, to the method that creates a helper starts a new thread. Request options aren't included in the params in any SDK except Ruby, so the app supplies them again. On a model with preserved thinking, the thinking blocks should be left out when `system` or `tools` changes.